# Design note: handling the Claude Tag credential object

A tool that manages Claude Tag Bundles through the beta Claude API works with the `bundle_credential` object, which Create Bundle Credential returns. The object describes a secret that a Bundle holds for an outside service. Claude Tag adds the secret to a session's requests to that service and keeps it from the session.

**Identify records by prefix.** `id` starts with `apc_`, and `bundle_id` starts with `capp_`.

**Expect no secrets.** `auth` describes the method only. A `bearer` credential lists header names without values, and a `basic` credential shows just its type.

**Parse more auth types than you can create.** Creation accepts `bearer`, `basic`, `gcp_service_account_key` and `oauth2_jwt_bearer`. The object's schema also includes `anthropic_oidc`, `aws_sigv4`, `body_param`, `mcp_oauth`, `oauth2_authorization_code`, `oauth2_client_credentials` and `gcp_iap`, all of which are managed in claude.ai.

**Respect `read_only`.** When it is true, the API can neither update nor delete the credential, and a person makes the change in claude.ai. The tool should disable its edit and delete actions for such records.

**Keep null and empty apart in `path_prefixes`.** In a returned object the two values differ:

| Returned value | Meaning |
|---|---|
| `[]` | Every path is allowed. |
| `null` | `read_only` is true. |

Displaying null as "all paths" would therefore be a mistake.

**Label timestamps accurately.** `created_at` and `updated_at` record creation and the latest change. `last_used_at` is null for a credential that was never sent, and it can lag behind the true last use.